The connection now appears in the Claude Console, and a developer for an orchard's harvest-planning app is stuck at the next step. Her local setup needs an address and a secret, and the creation dialog is closed.

For MCP tunnels on Claude Platform (research preview), which let Claude call a private MCP server, both values are inside the tunnel itself. She opens the newly created tunnel and finds the **Connection** section, which holds:

- **Domain**, a hostname that looks like `abcd1234.tunnel.anthropic.com`
- **Token**, which she shows by clicking the eye icon and then copies

This hand-copying is part of the quickstart's manual credential provisioning. The two values go into shell variables for the Docker Compose setup:

```bash
export TUNNEL_DOMAIN=YOUR_TUNNEL_DOMAIN_HERE
export TUNNEL_TOKEN='eyJ...'
```